**Does it matter whether my prompt describes the repo as a client's project or as the agent's own? Using Claude Fable 5.2.**

Yes, Claude Fable 5.2 pays close attention to who owns the code. In Anthropic's testing on small coding tasks, presenting the code base as someone else's made the model tend to add to the existing structure, even when that meant duplicating code already there. Saying nothing about ownership produced the same tendency.

When the prompt said the code base was the model's own, it often consolidated duplicated code, and it sometimes made related fixes without being asked. So a "client's project" framing leans toward additions that follow the current layout, while an ownership framing leans toward restructuring. Choose the one that matches the changes you want.